The workspace's default inference geo, `default_inference_geo`, is the fallback for Claude Managed Agents. Inference geo means the geography where model inference runs, either `"us"` or `"global"`. An agent may pin `inference_geo` in its model configuration, but the pin is optional. When the configuration has no pin, the agent follows the default of its workspace on each request.